**A new role replaces the old one**

Updating a service account's workspace role through the Claude API is a replacement. If a service account is a `workspace_admin` and the update sends `workspace_user`, the account's role in that workspace becomes `workspace_user`, and the admin role is not kept alongside it. The new role travels in the JSON body of an Update Service Account Workspace Member request, in a field of type `NoBillingWorkspaceRole` called `workspace_role`:

```json
{
  "workspace_role": "workspace_user"
}
```